**The reg-feed-watcher skill: what it does and when it runs**

Anthropic's GitHub repository anthropics/claude-for-legal contains a plugin called regulatory-legal, titled Regulatory Counsel, and one of its skills is `reg-feed-watcher`. The skill checks regulatory feeds and reports what has appeared since the last check. Results pass through the user's materiality threshold, the user's own definition of what counts as "material", and whatever remains is grouped by materiality tier. An optional argument, `--since DATE`, is accepted.

The skill is blunt about why it filters: "The filter is the value — unfiltered feeds are noise."

Three situations call for it. A user may say "check the feeds", "what's new" or "regulatory update". The scheduled agent may run it. Or a user may paste a regulatory development by hand for classification and diff.

Before pulling anything, the skill tells Claude to read the user's settings from one file:

```
~/.claude/plugins/config/claude-for-legal/regulatory-legal/CLAUDE.md
```

That file supplies the watchlist of regulators, the materiality threshold, the feed configuration and, if one has been set, the output path for the digest.

Input then comes from three feed tiers, which are separate from the materiality tiers used to sort results. Tier 1 consists of free feeds, the Federal Register API and direct regulator RSS; every installation has it and it is always active. Tier 2 consists of paid feeds, namely a paid regulatory feed MCP and the CourtListener MCP. Tier 3 is manual entry. The second and third tiers are additive: the skill says to use them if they are configured and skip them if they are not.

The plugin's README states that every output is a draft for attorney review, not a legal conclusion.